**Decision guide: which side of the line is your project on?**

The Claude Academy course "AI Fluency for Creative Work" gives creative practitioners a single test for sorting the roles that AI can play. The test comes from Lesson 7, "AI roles as Delegation outcomes", which treats each role as the result of a Delegation decision, meaning a decision about what part AI takes in the work.

**Ask first:** will AI-generated material appear in the final work that the audience encounters?

| Answer | Roles on that side |
|---|---|
| It will not appear | No AI, Consultant, Tool Builder |
| It will appear | Co-Creator, Medium |

**If the answer is no,** three outcomes remain open. AI may be absent entirely, or it may occupy the Consultant or Tool Builder role.

**If the answer is yes,** the choice narrows to two outcomes, Co-Creator and Medium.

**If you have never asked the question,** the lesson is aimed at that gap. One of its stated goals is to help learners make more intentional decisions about whether AI-generated material reaches the final work.

The test identifies a side, and a side holds more than one role. For that reason the lesson also teaches learners to distinguish all five common outcomes from one another. Its third goal turns the scheme toward the learner's own work: finding each touchpoint where AI is used and mapping it to the role it occupies.